The Zoom Meeting SDK for Linux is a C++ native SDK, according to the Linux guide in the Zoom plugin for Claude (anthropics/knowledge-work-plugins). The guide says it is designed for three things. The first is headless meeting bots, which join meetings without a UI. The second is raw media access, meaning capturing and sending audio and video streams. The third is server-side automation for scalable meeting integrations.